**Managing On-Call Kit routines**

Routines in the On-Call Kit (anthropics/oncall-kit), the standing instructions that a human pastes into a channel for Claude, are managed from that same channel. Three actions are available there. A person can ask "what routines are set up here?", describe an edit, or ask to disable a routine by name, which `templates/routines.md` illustrates with a placeholder:

```
disable the {{Friday rollup}}
```

Anyone in the channel can do all three, and the kit states that this is by design.